The lookup returns no match for a wine distributor that signed directly with a sales-forecasting assistant. Its developer wonders whether to flag the distributor anyway, or to record a permanent no.

Neither fits Enterprise Frontier Safeguards (EFS) onboarding on Claude Platform. When a customer who has a direct agreement with the platform is absent from Anthropic's EFS eligibility list, the platform raises that customer with its Anthropic account team. Approval can still follow.

In the meantime, the distributor is handled as a customer without EFS, and that lasts until Anthropic approves them. A customer with neither EFS nor zero data retention (ZDR) has their requests sent through the workspace without EFS. The developer records the distributor as awaiting an answer from the account team and doesn't mark their user profile as eligible on a guess.